Before a planning meeting, an engineering manager needs a short account of what keeps quality up when an agent builds software over many sessions, and whether a person can still step in.

In the anthropics/cwc-long-running-agents repository, three primitives form the quality loop. The Default-FAIL contract starts every criterion as `false`, and the agent can't mark it passing without opening evidence first. The fresh-context evaluator is a separate agent with no Write/Edit tools that grades the work from a context window that never saw the build. The agent-maintained handoff has the agent write its own progress notes and commit to git so the next session picks up cleanly.

For her second question, the repo includes two more hooks, called operator-control hooks, for when a person wants to watch or intervene.